**Asking Linear about yourself, your colleagues and the workspace**

Workspace-level details in Linear, such as `userCount`, `createdIssueCount`, `urlKey`, `subscription`, `templates` and `integrations`, are fields of `organization`. The members of that workspace come from `users(filter, first, includeDisabled)`. To learn who the request is authenticated as, along with that person's `email`, `admin` value, `teams`, `assignedIssues` and `createdIssues`, query `viewer`. The same person's preferences and notification settings live under `userSettings`. Anthropic documents these entry points to Linear's GraphQL API in the linear-api skill of its claude-tag-plugins repository.

```graphql
{ organization { name urlKey userCount createdIssueCount } }
```